Several Microsoft 365 and Slack tools in Claude Desktop ran without an approval prompt after v20.12914.0 (2026-12-31). For chats and tasks, these were `slack_send_message_draft` and the read tools of any `http` server entry called Microsoft 365 or `m365`, including spellings with `-`, `_`, or different capitals. For Code in Auto and Bypass permissions, they were most write tools of built-in Microsoft 365. An administrator keeps the prompt by setting `toolPolicy` to `ask`. The change was made to the `managedMcpServers` setting.